# Sessions in the Claude Agent SDK

While an agent built with the Claude Agent SDK works, the SDK keeps a running record called a *session*. The record holds the prompt you sent, each tool call the agent issued, the result that came back from each tool, and every response the agent gave. The SDK saves this history to disk automatically, which is what makes it possible to come back to the conversation later.

Coming back restores the agent's context in full. An agent that read twelve files and settled on a refactoring plan still knows those files, its analysis and its decision when the session is reopened. Three situations make use of this: asking a follow-up question, recovering after an interruption, and branching off toward a different approach.

Not every program needs to think about sessions. A one-shot task, meaning one prompt with nothing after it, is handled by a single `query()` call and needs no extra setup. Session management begins to matter once several prompts should share the same context.

For those cases the SDK provides three option fields on `query()`, named continue, resume and fork. In Python they are set through `ClaudeAgentOptions`, and in TypeScript through `Options`. Continue and resume both reopen an existing session and append to it. Fork behaves differently. It creates a new session whose starting point is a copy of the original's history, and the original is left unchanged. An engineer who wants the agent to attempt a second design, while keeping the first conversation available as a fallback, would fork rather than resume.